Searching Anthropic's Rust SDK for a way to summarize a growing conversation on the client turns up nothing, and the reason is structural. That kind of summarization is part of the tool runner helper, which the Rust SDK does not include, so `compaction_control` is unavailable there. Long Claude API conversations written in Rust are handled by the server-run alternative that Anthropic recommends over SDK compaction anyway: server-side compaction at a token threshold.